To make teardown a single click, an engineer at an event-ticketing startup wants one Argo CD Application to own everything behind Claude's access to the seating tools. That would include the Kubernetes Secret holding the company's certificate authority (CA).

For an MCP tunnel stack in Claude Enterprise that uses your own CA, this one object should stay out. When the CA's Secret is among the Application's manifests, an Argo CD prune could remove it, and so could a cascading delete. The engineer should keep the CA's Secret outside the manifests of the tunnel stack's Application. It is a different object from the Secret that the stack's setup component creates for the certificates, which has the Application's name. The advice about manifests concerns the CA's Secret that the company itself supplies.